**Ultrareview**

Ultrareview is a Claude Code feature for reviewing code. It runs a deep code review that is multi-agent, meaning more than one agent takes part, and the review runs in a cloud sandbox. Ultrareview is one of several Claude Code features related to cloud sessions, alongside projects, which coordinate parallel cloud sessions, and cloud scheduled tasks, which automate work.